The control matrix is the table that the sox-testing skill, part of Anthropic's Finance & Accounting plugin, tells Claude to present after identifying the key controls for the chosen control area. Its columns are control number, control description, type (manual, automated or IT-dependent), frequency (daily, weekly, monthly, quarterly or annual), key/non-key, risk (high, medium or low) and assertion, meaning the financial statement assertion the control relates to, such as completeness or accuracy.